A teaching assistant runs students' submitted programs on a Windows laptop and wants an exact list of where those programs can save files.

In the alpha Windows implementation of Anthropic Sandbox Runtime (srt), the answer comes from the write-restricted token that each sandboxed process runs under. Its restricting SIDs (security identifiers) are the sandbox account, `Everyone`, `RESTRICTED`, and one identifier per `allowWrite` root of the session. An `allowWrite` root is a path listed under `filesystem.allowWrite`:

```json
{
  "filesystem": {
    "allowWrite": ["."]
  }
}
```

Three kinds of location are therefore writable: the session's `allowWrite` roots, the sandbox account's own profile, and locations writable by `Everyone`. The third kind stays writable even if she never listed it. The token limits writing only; reads are unaffected by it.